**Defining `computer_20250124`**

`computer_20250124` is a version of the computer use tool available in the Claude API beta Messages endpoint (POST `/v1/messages`). A definition must contain `type: "computer_20250124"`, `name: "computer"` and the two numeric fields `display_width_px` and `display_height_px`. It may also contain `display_number`, which is optional and takes either a number or null.

```json
{
  "type": "computer_20250124",
  "name": "computer",
  "display_width_px": 1024,
  "display_height_px": 768
}
```